# Design note: flattening two Compliance API activity types into table rows

Our loader copies activities from the Compliance API feed (`GET /v1/compliance/activities`) into tables. This note covers two types with fields of their own.

## `org_external_storage_created`

This activity records an organization registering a bucket it owns as External Storage. The `provider_config` field is a union. An `Aws` object describes an Amazon S3 bucket and a `Gcp` object describes a Google Cloud Storage bucket. Both have `bucket_name` and `region`, so those become shared columns. They differ in one field: type `"aws"` has `account_id` for the AWS account owning the bucket, and type `"gcp"` has `project_number` for the Google Cloud project holding it. Each gets a nullable column. Since the nested `type` is optional, the Python mapping reads it with `.get()`.

```python
cfg = activity["provider_config"]
row = {
    "external_storage_id": activity["external_storage_id"],
    "provider": cfg.get("type"),
    "bucket_name": cfg["bucket_name"],
    "region": cfg["region"],
    "account_id": cfg.get("account_id"),
    "project_number": cfg.get("project_number"),
    "display_name": activity.get("display_name"),
    "user_profile_id": activity.get("user_profile_id"),
}
```

The last two columns are nullable as well. The feed leaves out `display_name` when the storage was given no name. It leaves out `user_profile_id`, the tagged ID of the user profile the storage is bound to, when there is no binding.

## `org_hipaa_artifacts_terms_accepted`

Here an organization owner has accepted the terms for using artifacts with the HIPAA configuration enabled. Two text columns hold the details. `terms_content_hash` is the hex-encoded SHA-256 digest of the terms accepted. `terms_version_label` is their version label, for example "2026-10-02". That example looks like a date, but the field is a string label, so the loader stores it unparsed.